`sandbox_egress_restricted` is an error code that the Claude API's beta Archive Federation Rule endpoint, `POST /v1/organizations/federation_rules/{federation_rule_id}/archive`, can return. It arrives with HTTP status 403, and it appears as the value of `error.details.error_code` in the response body. The endpoint, like any method of the Claude API, can also return the general HTTP errors.